Every call that a veterinary clinic's appointment assistant makes to Claude gets a home-made ID generated in the app, so that log lines can be matched up later. The developer wonders whether the Claude API already labels each request itself.

It does, and the Anthropic Python SDK surfaces that label. Every response object has a `_request_id` property, filled in from the `request-id` HTTP response header:

```python
import anthropic

client = anthropic.Anthropic()
message = client.messages.create(
    model="claude-opus-5-6",
    max_tokens=1024,
    messages=[{"role": "user", "content": "Draft a vaccination reminder for a puppy."}],
)
print(message._request_id)  # e.g. req_018EeWyXxfu5pfWkrYcMdjWG
```

Python programmers usually read a leading underscore as "internal, do not touch". That convention does not apply to this name: `_request_id` is a public property, and the clinic's code can read it and write it to its logs.